**Can Claude help me figure out what order to teach my course in?**

*I have all my topics picked for the semester. I just can't settle on the sequence. Is this something Claude can do, or is it only good for writing the descriptions?*

Claude can help with the sequence itself. Attach your syllabus to a chat and ask about the order of the topics, and Claude draws a dependency graph as part of its reply, right in the conversation. A dependency graph connects each topic to the ones students must learn first. It separates the weeks that real prerequisites hold in place from the weeks you can move around, and you can keep working through the order with Claude in the same chat.